**Provider profiles for Common Room's contact-actions skill**

Several tools connected to Common Room offer more than one kind of destination, and the contact-actions skill in the Common Room plugin sets different rules for each. A sender is the person who can send, listed by commonroom_list_action_destinations with `kind: sender`.

**HubSpot** has two paths under enroll_in_sequence. Sequence enrollment sends messages now and on the schedule, and it needs a sender. A workflow takes no sender and runs its own automation of property updates, tasks and emails, and Claude is told to describe it that way rather than as an email send.

**Salesloft** appears three ways. Ordinary enrollment needs a sender. An AI email task, a RoomieAI email that the owner reviews and sends from Salesloft, needs the Salesloft user whose queue gets it. An export_to_crm run needs the Salesloft user who will own the people.

**Outreach** requires a sender for enrollment, and an export to it requires the mailbox that will own the people.

**Zoom Engage** sends as the seller by default.

**Apollo, Groove, Nooks and Gong** each need a sender for enrollment.

**Salesforce** campaigns are reached through enroll_in_sequence and can start the customer's own automation.

Four of these providers, namely Gong, HubSpot, Outreach and Zoom Engage, should be given the sender when destinations are listed with `kind: destination`, so that personal flows and sequences are included. For any CRM export, the provider ID returned by `kind: provider` serves as the destination.